**Using the API without a key: reading the setting's history**

An organization setting lets members reach the API by signing in to an app instead of using an API key. If that setting had not been set for the organization, it was on, so the Claude API's compliance feed may show a change with `previous_value` null; read that null as on, not off. Such changes arrive from `GET /v1/compliance/activities` inside the `updates` array of a `ClaudeOrganizationSettingsUpdated` activity, with the new state in `current_value`. The update's `type` is `keyless_sign_in_enabled`.